For months, Leila kept Claude Code working at her analytics firm by refreshing her `gcloud` login each morning. After an update, refreshing it no longer gets her prompts through, and a colleague on Microsoft Foundry reports the same about his `az login`.

Their organization uses in-app sign-in, where Claude Code signs developers in to the cloud provider with the method set in the Enterprise Admin Console. Once Claude Code uses it, a developer's own cloud credentials stop signing model requests. On Google Cloud, that covers credentials such as a `gcloud` login or a key file. On Microsoft Foundry, it covers credentials such as an `az login`, or a Microsoft Foundry key or service principal in the shell. Earlier Claude Code versions, which lack the in-app sign-in, do sign model requests with those credentials. Both developers now run `/login` in Claude Code.